The Building Effective Agents Cookbook, found under `patterns/agents` in the `anthropics/claude-cookbooks` GitHub repository, sorts its agent workflows into two categories. The first is called Basic Building Blocks and has three entries: Prompt Chaining, Routing and Multi-LLM Parallelization. The second, Advanced Workflows, has two: Orchestrator-Subagents and Evaluator-Optimizer.